# Following the click: where a Claude button sends the browser

A Claude button is an ordinary link, so its `href` decides the first stop after a click. In the samples for Claude Platform OAuth (a beta service whose endpoints, parameters and behavior can change, and which might not be suitable for production use), that first stop is the developer's own server. No Anthropic address appears in either `href`.

**Trace one: signing in.** A visitor looks at a login screen where the Claude sign-in button sits alongside the app's other sign-in options. The opening tag of that button is:

```html
<a class="claude-button" href="/auth/claude">
```

The browser requests `/auth/claude` from the application's back end, and that route starts the sign-in.

**Trace two: approving Linked billing.** A user clicks the button labeled "Link your Claude organization", which opens with:

```html
<a class="claude-button" href="/claude/billing/link">
```

This request also reaches the application's back end, at the route that starts the approval of Linked billing.

Both paths are sample values. What matters is that each `href` names the back-end route that begins the matching flow, which means the developer has to provide that route before the button does anything useful.

**Matching labels to routes.** Three labels begin with the same three words, and pairing one with the wrong route would start a flow that the label does not describe:

| Label | Button | Sample `href` |
|---|---|---|
| Link your Claude account | Sign-in | `/auth/claude` |
| Link your Claude identity | Sign-in | `/auth/claude` |
| Link your Claude organization | Linked billing | `/claude/billing/link` |

Only the organization wording goes with the approval route. The account and identity wordings are sign-in phrases despite the shared verb.